Five kinds of answer are extracted from a target's contracts in the default M&A review table of Anthropic's claude-for-legal tabular-review skill. Lengths of time, such as the initial term, the termination notice period and confidentiality survival, use `duration`. Money figures, namely the liability cap and minimum commitments, use `currency`. The effective date uses `date`. The counterparty name, governing law and notice requirements use `verbatim`, and columns with a fixed options list use `classify`.

```yaml
    - id: term
      label: "Term"
      type: duration
      prompt: "What is the initial term?"
```

These five types make up the "M&A Diligence — Standard" schema.